Amara, a developer at a property-listings firm, ran the Claude Cookbook's multi-agent latency notebook and watched a lead agent and four helpers tabulate sorting algorithms. She wants the same timing behavior for listing research and is unsure which Python pieces to preserve.

The notebook has no built-in task; the sorting question only checks the wiring. On her own task she keeps four things: `TeamClock` (the team's shared clock, which also carries any budget), `clock_line`, `stamp_elapsed` and `TIME_MATTERS` (the one latency pressure sentence).

She brings her own tools, system prompts and questions through these swap points:

- `TASK_TOOLS`, the task tools given to the lead and helpers, empty in the wiring check
- `make_task_handlers`, which supplies the task handlers
- the two system prompts, `LEAD_SYSTEM` and `HELPER_SYSTEM`
- the question

The default model is `claude-fable-5-1`. Changing `COOKBOOK_MODEL` may vary the effect, since Claude Opus 5 and earlier are not fully tested.